A subagent in the TypeScript Agent SDK can be given its own mode for handling permissions when it executes tools, for example `"acceptEdits"` to auto-accept file edits. Whether that mode is actually used depends on the subagent inheritance rules, which determine when it applies. The setting is the `permissionMode` field, of type `PermissionMode`, on the `AgentDefinition` that configures the subagent in code.

```typescript
const agent: AgentDefinition = {
  description: "Use for formatting fixes",
  prompt: "You fix formatting.",
  permissionMode: "acceptEdits"
};
```